**Q: Why did the Claude Security plugin give me a note instead of a patch for one finding?**

The independent review of that fix could not vouch for everything required. The Claude Security plugin for Claude Code has each fix reviewed by agents other than the one that wrote it, and it writes a patch only when the review can vouch for three things:

1. The change addresses that one finding.
2. It introduces no new vulnerability.
3. It leaves the code's behaviour otherwise unchanged.

A change to which inputs the code accepts counts as a behaviour change under the third condition. When the review cannot vouch for all three, you get a short note explaining why in place of a patch.